**How to unlock and withdraw a tool in stages with the Claude API**

Suppose a coding agent may read files from the start and should get `edit_file` only after the user approves a plan. Both tools are known up front. On models with preserved thinking, rewriting `tools` midway can invalidate earlier thinking, so the change is made with system messages.

**Step 1. Confirm support.** Check that your platform accepts mid-conversation system messages. Where it does, all models with preserved thinking take them.

**Step 2. Declare everything on the first request.** Mark `edit_file` with `defer_loading: true`, which holds it out of Claude's context for now. Leave `read_file` without the flag. At least one tool must be non-deferred, or the request can get a 400 error naming `defer_loading`.

**Step 3. Send a beta header.** Offering or removing a declared tool by name works with either `inline-tools-2026-09-15` or `mid-conversation-tool-changes-2026-07-01`.

**Step 4. Offer the tool.** After the user message that approves the plan, append this message and keep it on later requests:

```json
{
  "role": "system",
  "content": [
    {
      "type": "tool_addition",
      "tool": { "type": "tool_reference", "name": "edit_file" }
    }
  ]
}
```

**Step 5. Withdraw it when needed.** Name the tool in a `tool_removal` block of another system message.

A `tool_reference` points to a tool that was already declared. For a tool that wasn't, the `tool_addition` block takes `"type": "tool_definition"` and a `definition` object with `name`, `description`, and `input_schema`. That form requires `inline-tools-2026-09-15`, and it can sit in the same system message as a `tool_reference` addition.